The tidy-up script for an astronomy club's observation planner touches only jobs where the agent appears to be waiting. Some of its close and remove calls fail anyway, with a 400 error.

In Claude Managed Agents (beta), a session's `idle` status means the agent is waiting for input. It doesn't prove that the work is done, because a workflow run can still be open. With a run open, archiving might return a 400 error or might succeed and end the run. Deleting might likewise return a 400 error or succeed.

The script needs an extra step before either call. It can wait until each run has ended, or send a `user.message` that asks the agent to stop its runs. Once the runs are over and the session is `idle`, it archives or deletes. A `user.interrupt` event doesn't end a run.